`cancel` and `list` are two management methods on `client.messages.batches` in the Claude Ruby SDK. The first stops a Message Batch and takes the batch ID as its argument. The second lists existing batches and is iterated by chaining `auto_paging_each`.

```ruby
client.messages.batches.cancel(batch.id)

client.messages.batches.list.auto_paging_each do |existing|
  puts existing.id
end
```

`batch.id` is the identifier on the object that `client.messages.batches.create` returned when the batch was submitted.